What should the follow-up request contain once a cipher-teaching toy's companion app has patched `primes.py` for Claude? Its developer planned to send only the success note.

Anthropic's text editor tool example with `claude-opus-5-6` sends more. The Python `client.messages.create` call repeats the earlier messages, Claude's whole assistant turn with both its `text` and `tool_use` blocks, and the same `tools` definition, then adds the result:

```python
response = client.messages.create(
    model="claude-opus-5-6",
    max_tokens=1024,
    tools=[{"type": "text_editor_20250728", "name": "str_replace_based_edit_tool"}],
    messages=[
        # Previous messages...
        {"role": "assistant", "content": [
            {"type": "text", "text": "I found the syntax error in your primes.py file. In the `get_primes` function, there is a missing colon (:) at the end of the for loop line. Let me fix that for you."},
            {"type": "tool_use", "id": "toolu_01PqRsTuVwXyZAbCdEfGh",
             "name": "str_replace_based_edit_tool",
             "input": {"command": "str_replace", "path": "primes.py",
                       "old_str": "    for num in range(2, limit + 1)",
                       "new_str": "    for num in range(2, limit + 1):"}},
        ]},
        {"role": "user", "content": [
            {"type": "tool_result", "tool_use_id": "toolu_01PqRsTuVwXyZAbCdEfGh",
             "content": "Successfully replaced text at exactly one location."},
        ]},
    ],
)
```

The `text_editor_20250728` type applies to Claude 4 and later models.